**A channel mention gets a notice or silence instead of an answer**

When an `@Claude` mention in a Slack channel returns only a notice, or nothing, one possible cause is that the earlier per-user Claude in Slack is still selected there. In Claude Tag admin settings, the **Claude Tag version** setting labels that choice **Legacy (disabled)**. You'll find the label among the options only where the workspace, channel, or **Slack** page itself is still set that way.